# Test Plan: Guarding Claude Opus 4.5 Model IDs with Python Assertions

Claude Opus 4.5 has a model ID on each platform that offers it, and several of those strings differ by only a character or a suffix. A few Python assertions over the application's own configuration catch an accidental edit before deployment.

```python
API_ID = "claude-opus-4-5-20251101"
ALIAS = "claude-opus-4-5"

def check_ids(cfg):
    assert cfg["claude_api"] in (API_ID, ALIAS)
    assert cfg["bedrock"] == "global.anthropic.claude-opus-4-5-20251101-v1:0"
    assert cfg["gcp_google_managed"] == "claude-opus-4-5@20251101"
    assert cfg["gcp_anthropic_managed"] == API_ID
    assert cfg["foundry"] == ALIAS
    assert cfg["platform_on_aws"] == ALIAS
```

**Check 1** allows two values, because the Claude API accepts the dated model ID or its alias.

**Check 2** expects the Bedrock-style ID, with its `global.anthropic.` prefix and `-v1:0` suffix. Amazon Bedrock serves Claude Opus 4.5 on the `bedrock-runtime` endpoint, through the InvokeModel and Converse APIs.

**Checks 3 and 4** cover the two offerings of Claude Models on Google Cloud. An at sign precedes the date in the Google managed ID. The Anthropic managed ID has a hyphen in that position, which makes it identical to the Claude API's dated ID.

**Checks 5 and 6** expect no date at all: `claude-opus-4-5` is the ID on Microsoft Foundry and on Claude Platform on AWS. Note that Claude Platform on AWS and Amazon Bedrock are separate entries with different strings.

**What these checks cannot show.** Matching strings say nothing about lifecycle status. Claude Opus 4.5 is deprecated and retires on January 22, 2027, so the plan needs a follow-up ticket to replace these expected values when the application changes models.